**Q: I assume a draft from the process-letter skill still goes past legal and the client before any buyer sees it. Is that what the skill says?**

A: Yes, its notes address both. The process-letter skill in Anthropic's Investment Banking plugin (anthropics/financial-services) says to coordinate with legal on any representations or commitments in the letter. It also says that the client should review and approve the letter before it is sent, because the client may want to adjust tone or terms. The skill's output fits that step: along with the formatted Word document (.docx), it specifies a track changes version for client review.